**Step by step: the inventory agent exercise at Code with Claude**

The Code with Claude session on composing multi-agent systems with skills and MCP (the Model Context Protocol) is organized around one practical exercise. According to its description on claude.com, the exercise has three parts.

1. **Inherit the agent.** Participants start with code that already exists: a 402-line inventory agent.
2. **Decompose it live.** They break the agent into pieces during the session itself, and the platform for this work is Claude Managed Agents.
3. **Run evals after every change.** Evals are evaluations of the agent. Participants rerun them each time they alter something in order to see what flips.

The third step repeats throughout the second, since each change to the agent is followed by another eval run.

These steps serve a single lesson. The session teaches a decision framework for placing logic in a multi-agent system, and it names three candidate homes for that logic: a tool, a skill, or a subagent. Its description poses this as a question of when logic belongs in each one, and it says participants will learn the framework "by doing," with the inherited inventory agent as the working material.